The second request budget on the Compliance API's remote session endpoints (for sessions run in the cloud) returns a 429 whose `retry-after` header is always `1`. That value is a minimum wait and does not state when the budget resets. Any `anthropic-ratelimit-*` headers on the response refer to the parent organization's shared limit, not to this budget. Back off exponentially when the 429 repeats.